A travel-agency developer in Los Angeles is building an agent that looks up events and opening hours for customers, and she wants its web searches to reflect where those customers are. She defines the agent with the `anthropic_beta_agent` resource of the Anthropic Terraform provider, which describes a Claude Managed Agents agent as code.

The setting she needs is `tools.agent_toolset_20260401.configs.web_search.user_location`, an approximate user location used to localize search results. It has four optional string fields: `city` takes a city name, `region` a region or state name, `country` a two-letter ISO 3166-1 code in uppercase, and `timezone` an IANA identifier. Inside the `web_search` config she writes:

```terraform
user_location = {
  city     = "Los Angeles"
  region   = "California"
  country  = "US"
  timezone = "America/Los_Angeles"
}
```

The country code must be uppercase, so she writes "US". Because every field is optional, she could supply only some of them.